The last cache breakpoint in a Claude API request separates cached content from text that can vary freely. Anything that differs per request, such as a timestamp, a queue position or a status line, belongs after it, at the end of the newest user turn. Placed ahead of the stable prefix, such text turns each request into a full cache write. Anthropic tested this with a 25-token status line. At the front of the system prompt it made every request write the whole conversation, and at the end of the newest user turn it left the cache read intact.